**What does fast mode cost on Claude Opus 5 through the API?**

Anthropic priced fast mode for Claude Opus 5 at $10 per million input tokens and $50 per million output tokens. The company made it available on the Claude API as a research preview. At those rates, an output token costs five times as much as an input token. A fast mode workload on Opus 5 that sends one million input tokens and generates one million output tokens comes to $60 in total, made up of $10 for the input and $50 for the output.